Visitors at a science museum type questions into a touchscreen kiosk, and the staff want each answer to unfold on screen piece by piece. The kiosk software is written in C#.

Streaming in the Claude API C# SDK fits this. The request is described by a `MessageCreateParams` object and started with `client.Messages.CreateStreaming(parameters)`. The stream yields `RawMessageStreamEvent` items, which are read with `await foreach`:

```csharp
var parameters = new MessageCreateParams
{
    Model = "claude-opus-5-6",
    MaxTokens = 64000,
    Messages = [new UserMessageParam { Content = "Why is the sky blue?" }]
};

await foreach (RawMessageStreamEvent streamEvent in client.Messages.CreateStreaming(parameters))
{
    if (streamEvent.TryPickContentBlockDelta(out var delta) &&
        delta.Delta.TryPickText(out var text))
    {
        Console.Write(text.Text);
    }
}
```

Each pass over a stream sends a new request, so the loop should run once. To end up with the complete `Message` too, the kiosk would add `.CollectAsync(aggregator)` to this same loop, using a `MessageContentAggregator`.